**Got a `vault_credential.refresh_failed` webhook. Should I retry or bother the user? I'm on TypeScript, if it matters.**

Diagnose first, since the right response depends on the type of error. Claude Managed Agents (beta) has a validation call for `mcp_oauth` vault credentials, the OAuth tokens stored for an MCP server:

```
POST /v1/vaults/{vault_id}/credentials/{credential_id}/mcp_oauth_validate
```

The TypeScript SDK exposes it as `client.beta.vaults.credentials.mcpOAuthValidate(...)`. The Python SDK equivalent looks like this:

```python
validation = client.beta.vaults.credentials.mcp_oauth_validate(
    credential.id,
    vault_id=vault.id,
)
print(validation.status)  # "valid", "invalid", or "unknown"
```

Branch on the top-level `status`. A result of `invalid` calls for prompting the end user to re-authorize, `unknown` calls for waiting and retrying, and `valid` needs no action.